Tomás has a spreadsheet of trusted reference sites copied straight from his browser, each starting with "https://" and some ending in a port number. He plans to paste them into his agent's search filter and asks what format it expects.

For the `web_search` tool in the Anthropic Terraform provider's `anthropic_beta_agent` resource, which defines a Claude Managed Agents agent, the filters are `allowed_domains` and `blocked_domains`. Each entry is a plain hostname such as "docs.example.com". It carries no scheme and no port, although an optional path suffix is accepted. He therefore strips the "https://" prefix and the port from every row.

```terraform
# under tools.agent_toolset_20260401.configs
web_search = {
  allowed_domains = ["docs.example.com"]
}
```

Each list holds at most 64 entries, so a longer spreadsheet must be trimmed. An empty list is rejected; if he wants no filter, he omits the field.